Fatima asked for a way to let library members renew books online, and Claude has handed back a tidy specification. It reads well, but she didn't write it and isn't sure what to check it against.

In the requirements and design play of Claude Academy's AI-native SDLC playbook, the product owner who ran the session reviews spec.md, the spec Claude wrote, against the original idea in intent.md. Two questions guide that review.

The first is whether the spec solves the stated problem. The second is whether the open questions from intent.md are answered or carried forward. Carrying one forward is acceptable. In the playbook's insurance example, the question "Do third-party loss adjusters need access too?" appears in the spec as "Not answered. Carried forward as concern 1." Fatima looks for the same treatment of each question in her own intent.md.